The customizable example text of Section 5.3 Lifestyle Considerations, in the NIH-FDA Phase 2/3 clinical trial protocol template, tells tobacco users that nicotine-containing products, including nicotine patches, are not permitted while they are in the clinical unit. It asks participants to abstain from strenuous exercise for "[x hours]", to be specified, before each blood collection for clinical laboratory tests, while allowing light recreation such as watching television or reading. It also asks them to minimize interactions with household contacts who may be immunocompromised. The template belongs to Anthropic's clinical-trial-protocol skill in anthropics/healthcare.